A technical product manager has to sketch a diagram for tomorrow's planning meeting. It should show what happens between a Zoom meeting beginning and her company's server receiving the live conversation.

The Real-Time Media Streams page in the Zoom plugin for Claude (Anthropic's knowledge-work-plugins repository) gives the sequence for Zoom RTMS, or Realtime Media Streams, in five steps:

1. A meeting starts with RTMS enabled.
2. The app receives the `meeting.rtms_started` webhook.
3. The app connects to the Signaling WebSocket.
4. The app connects to the Media WebSocket.
5. The app receives live audio, video, transcript, chat and share data.

Her diagram needs two separate WebSocket boxes, with signaling drawn before media, and a webhook arrow ahead of both. The first step also carries a condition worth labeling: the flow begins only with a meeting that has RTMS enabled.